Whether a contract reaches nda-review or vendor-agreement-review in Anthropic's Commercial Counsel plugin depends on its title. Master Services Agreement, Professional Services, Statement of Work and Consulting Agreement all point to vendor-agreement-review. For nda-review, the title must contain Non-Disclosure, NDA or Confidentiality Agreement, and there is one condition: the document has to be the main agreement. Both mappings appear in the routing table of the `/commercial-legal:review` skill.